**Batch processing, token counting, and streaming with structured outputs**

Batch processing, token counting, and streaming each work with Claude's structured outputs, the feature that makes responses follow a schema. Batch processing handles structured outputs at scale with a 50 percent discount. Token counting returns a count of tokens without compiling the schema. Streaming delivers the structured output in pieces as it is produced.